**System text that applies to a single user turn**

An instruction meant for just one user turn does not have to be deleted from history afterward. In the beta Messages API, keep resending the `role: "system"` message as is, and it is hidden from the model once a newer `role: "user"` message appears in `messages`. That behavior comes from `"clear_at": "next_user_message"`. Leaving the field off gives `"never"`, which shows the text on each request containing the message. User and assistant messages cannot carry `clear_at`.

```json
[
  {"role": "user", "content": "Hello there."},
  {"role": "system", "content": "Be brief.", "clear_at": "next_user_message"}
]
```